The developers at Tomás's logistics company install Claude Code plugins from wherever they find them. He has been circulating a spreadsheet of approved catalogs and wants the tool to enforce it.

The managed setting `strictKnownMarketplaces` does this. It is an allowlist of marketplaces, the plugin catalogs Claude Code fetches from a git repository, URL, or local path. Each entry is a source object:

```json
{
  "strictKnownMarketplaces": [
    { "source": "github", "repo": "your-org/approved-plugins" },
    { "source": "git", "url": "https://gitlab.example.com/tools/plugins.git" },
    { "source": "url", "url": "https://plugins.example.com/marketplace.json" },
    { "source": "file", "path": "/opt/marketplace/marketplace.json" },
    { "source": "directory", "path": "/opt/marketplace/plugins" }
  ]
}
```

The `github` and `git` entries accept optional `ref` and `path` fields, and `file` and `directory` entries need absolute paths. Most entries match exactly. The exceptions are `hostPattern` and `pathPattern` entries, which match as regular expressions, and `github` owner wildcards, which match by owner.